"The session went quiet, so the report must be good." A brewery's developer built that assumption into a tool where an agent writes quarterly distributor reports, and one day it marked a mismatched job as approved.

Claude Managed Agents (beta, `managed-agents-2026-04-01`) runs such work as an outcome, where a grader checks the agent's artifact against a rubric. The session becomes `idle` after `satisfied` and also after `failed`, so `idle` alone does not reveal which verdict was given. Read `result` on the `span.outcome_evaluation_end` event instead.

`satisfied` is terminal for that outcome: the rubric was met. `failed` means the rubric fundamentally does not match the task. In the brewery's case, the `description` asked for a report on keg sales only, while the `rubric` required that the report cover canned products only. The remedy is to make the two agree and send a new `user.define_outcome` event.